**Leading a local Claude community**

People who want to build and lead a community of Claude builders in the city where they live can do so with Anthropic's support. Anthropic offers this under the line "Build and lead the community you want to see." The role is local in scope, tied to the person's own city, and its title is Claude Community Ambassador.